`perf_fields` is a list in an eval's `_state.json` that declares custom performance columns for the full report viewer in the `/claude-api build-eval` workflow. By default the viewer reads these side-channel keys from `results.jsonl` rows by exact name:

```
latency_s
tool_calls
web_searches
usage: {input_tokens, output_tokens, cache_read_input_tokens, cache_creation_input_tokens}
```

When the runner did not track some of them, or the Claude app's flow has different meaningful per-case fields, `perf_fields` makes the table show what was measured in place of zeros.